**Our overnight Java job talks to Claude, and I'd love it to be a bit more stubborn when something fails. Where do I turn up the number of attempts?**

Call `maxRetries` on the client builder when you create your Anthropic Java SDK client. This example sets four retries in place of the default two:

```java
import com.anthropic.client.AnthropicClient;
import com.anthropic.client.okhttp.AnthropicOkHttpClient;

AnthropicClient client = AnthropicOkHttpClient.builder()
    .fromEnv()
    .maxRetries(4)
    .build();
```

The number counts retries, not total attempts: the default of two retries means three attempts in all. The setting changes how many times the SDK tries again for retryable failures, such as connection errors, timeouts, 429 Too Many Requests and 5xx server errors.